The `created_at` filters on `GET /v1/compliance/apps/sessions/local` (Compliance API, Claude Enterprise) are `created_at.gte`, `created_at.gt`, `created_at.lt`, and `created_at.lte`. Each expects an RFC 3339 timestamp whose UTC offset is mandatory, as in `2026-07-01T00:00:00Z`. When a lower and an upper bound are both sent, the upper one has to be later, or the call returns 400 Bad Request. One pairing is exempt from strict ordering: `created_at.gte` with `created_at.lte` may use the same timestamp.